Streaming an on-demand compaction response on the Claude API (beta header `compact-2026-09-04`) delivers the `compaction` block, which holds the conversation summary, in one piece. A single `content_block_start` event contains the complete block, and `content_block_stop` follows. No `content_block_delta` events are sent. `ping` events may show up ahead of these two events or between them.